**Q: Some of our Macs on an older Claude Code build exit with `plutil did not finish converting it`. I've checked the profile and it looks fine. What am I missing?**

Possibly nothing in the profile itself. Before Claude Code v2.1.321, `plutil did not finish converting it` on the `Detail:` line of the `Unable to read managed policy settings.` error could mean that Claude Code had timed out while reading a valid profile. The profile here is the macOS managed preferences profile that carries your organization's managed settings.

Update those machines to v2.1.321 or later. Those versions name the cause in the message, and they read the profile a second time after a timeout.